# Troubleshooting: the official Claude Code marketplace is missing on some machines

**Symptom.** Your managed settings (the organization-wide Claude Code policy) permit the official plugin marketplace, `anthropics/claude-plugins-official`, yet some machines don't have it registered.

**Cause 1: it is only on the allowlist.** `strictKnownMarketplaces` says which sources are permitted and registers none of them. Registration comes from an `extraKnownMarketplaces` entry. That entry has to pass the allowlist too: when no allowlist entry matches a managed marketplace's source, Claude Code refuses to register it.

**Cause 2: the machine has no interactive use.** Self-registration of the official marketplace happens only in an interactive terminal session, and there only if the allowlist permits it. It never happens in a `-p` run or in a terminal attached to a cloud session.

**Cause 3: an earlier policy blocked it.** When a machine has run under a policy that blocked the official marketplace, such as the empty `[]` allowlist that locks every source out, Claude Code records the blocked attempt. Relaxing the policy later doesn't trigger a retry. Three things register the marketplace again on that machine: an `extraKnownMarketplaces` entry, an `enabledPlugins` entry for one of its plugins, or a manual `/plugin marketplace add`.

**Fix.** Do what most organizations do: allow the official marketplace and your own, and register both explicitly so that every machine gets them.

```json
{
  "strictKnownMarketplaces": [
    { "source": "github", "repo": "anthropics/claude-plugins-official" },
    { "source": "github", "repo": "your-org/your-marketplace" },
    { "source": "skills-dir" }
  ],
  "extraKnownMarketplaces": {
    "claude-plugins-official": {
      "source": { "source": "github", "repo": "anthropics/claude-plugins-official" }
    },
    "your-marketplace": {
      "source": { "source": "github", "repo": "your-org/your-marketplace" }
    }
  }
}
```